White lettering on a filled bar turns into a black block on a photocopier, and classroom handouts get photocopied often. For that reason, titles and table headers on Claude's printable lesson pages use dark text, each page keeps a print margin, and the background stays plain white (#ffffff). Since printing is expected in black and white, color is permitted only when no meaning rests on it. These rules for Design canvas pages come from `claude-artifact.md`, the rendering guide of the `k12-lesson-plan-creation` skill in the anthropics/k12-teacher-skills repository.